An operations team running an incident-response bot wants its monitoring MCP server asked for its tool list once per conversation, not repeatedly. A developer proposes a home-made cache in front of the server.

The Claude API beta `mcp-client-2026-09-15` already handles reuse. When the API fetches an MCP server's tool list, the response starts with one `mcp_tool_listing` block per server fetched. Later requests reuse that list instead of asking the server again, provided the bot does two things. It sends the assistant message back as it came, listing blocks included, and it keeps the `mcp-client-2026-09-15` header on every request that carries such a block. In Python, with the parsed JSON response:

```python
messages.append({"role": "assistant", "content": response["content"]})
```

The beta is available on the Claude API and on Claude Models on Google Cloud (Anthropic managed), and replaces `mcp-client-2025-11-20`, which it includes.